**The switch under Review**

The switch under **Review** in Organization settings > Claude Ship on claude.ai is the starting point for setting up Code Review, Claude Code's reviewer for GitHub pull requests. An Owner or Claude Ship admin turns the switch on and then clicks **Turn on** in the **Turn on Code review** dialog. If the Claude organization already has the Claude GitHub App linked or repositories added, no other dialog follows, and Code Review is on at that point.